A research assistant has spreadsheets, images and drafts for one company report scattered across his desktop, and he wants a tidy place for them before the work goes further.

Anthropic's initiating-coverage skill, found in the financial-services GitHub repository, recommends a project folder with one subfolder for each of its five tasks:

```
ProjectFolder/
├── Task1_Research/
│   └── [Company]_Research_Document.md
├── Task2_Model/
│   └── [Company]_Financial_Model.xlsx
├── Task3_Valuation/
│   └── [Company]_Valuation_Analysis.pdf
├── Task4_Charts/
│   ├── chart_01.png
│   └── ... (25-35 files)
└── Task5_Report/
    └── [Company]_Initiation_Report.docx
```

The research document is a Markdown file, the model an Excel workbook, the valuation analysis a PDF and the final report a Word document, while Task4_Charts holds 25–35 files such as chart_01.png. The layout is a recommendation for use during the workflow, and [Company] stands for the name of the company being covered.